Getting DevExtreme into an app can involve scaffolding the project, installing devextreme together with its UI wrapper, choosing a version and loading a theme. DevExpress's Dx Devextreme plugin for Claude has a skill for these steps. It applies to existing apps as well as new ones, in Angular, React, Vue, jQuery or ASP.NET Core (Razor), and its name is devextreme-app-setup.